One kind of claude.ai project must be emptied before it can be removed, and the other takes its contents with it. Attached chats block removal of a classic project, the kind that bundles chats, and the Compliance API answers 409. A project in the new projects experience, where Claude coordinates work in one ongoing conversation, loses its remote sessions, attachments and Claude's memory for the project in the same operation, although some content can remain afterward. Claude Enterprise organizations reach both behaviors through a single endpoint, Delete project, and the `is_coordinated` field identifies which one applies.